**What do I show users while a commerce agent is still running searches?**

Show a short progress line in plain language for each step, such as "finding hotels near the water." Anthropic's September 2, 2026 guide to commerce agents calls this technique "show the work" and pairs it with streaming UI components as a way to cut perceived latency. The line can come from arguments the tool already has, like the query for a product search, or you can add a `user_facing_message` parameter that prompts the model to write it. Changes like these live in the harness, the code that runs the agent. In the guide's comparison, with the agent, tools and prompt held constant, total time was about the same, while the moment the user first saw something was quite different.